**Sending a fetched web page to Claude Haiku for its summary**

Once a web page has been downloaded and placed in a prompt, a single request to the Claude API produces the summary. The Claude Cookbook's web page summarization recipe makes that request in Python, naming Claude Haiku by its model ID and setting `max_tokens` to 2048:

```python
from anthropic import Anthropic

client = Anthropic()
MODEL_NAME = "claude-haiku-5-5"
messages = [{"role": "user", "content": prompt}]
response = client.messages.create(model=MODEL_NAME, max_tokens=2048, messages=messages)
```

In this code, `prompt` is the string with the page content and the summarizing instruction. The Anthropic Python library method that sends the request is `client.messages.create`.